Although an uploaded Plugin manifest allows 500 characters of descriptive text, a client of the Claude Plugins API should expect longer strings in responses. Text drawn from a `SKILL.md` gets truncated to 500 characters in the manifest. If that manifest text matches the opening 500 characters of exactly one distinct skill `description` among the version's `components`, the API substitutes the skill's own text. Claude Enterprise organizations meet this behavior in the `description` field of the plugin version returned by Create Plugin Version.